For an application that rereads a large cached prompt, ten million cached tokens cost $10 on Claude Fable 5 or Claude Mythos 5, where the read rate is $1 per million. Claude Fable 5.1 charges $2.50 for that volume at $0.25 per million. The lowest rate of the three Fable releases is $0.20 per million, or $2.00 in total, and it belongs to Claude Fable 5.2. Its writes are priced separately, at $16 per million tokens for a 1-hour cache and $10 for a 5-minute cache.